Anthropic does not check whether the details a platform sends about its customer are accurate, so a country or name recorded for someone who uses Claude through that platform is unverified. Apart from those details, the record holds only the program status or enforcement status that Anthropic sets, if any, and it holds no conversation content from Claude API requests. On Claude Platform this per-customer record is called a user profile.